`shell-snapshots/` and `backups/` are two directories under `~/.claude/` that Claude Code's `claude purge` command does not touch, because they are not project-scoped. The purge plan warns about both with lines like these:

```text
shell-snapshots/ are not project-scoped and will not be touched
backups/ may still contain this project entry in old .claude.json snapshots (/home/user/.claude/backups)
```

As the second line says, the purged project's entry can survive in `backups/`.